**Is a 12 percent drop in what each support ticket costs us a decent outcome after moving routing to Claude?**

It falls inside a common target. Many organizations aim to cut cost per ticket by 10–15 percent once an improved routing system is in place, and 12 percent sits within that range. Cost per ticket means the average cost of resolving each support ticket. Efficient routing should help push that average down, and the effect is expected over time, so keep tracking it after launch. One caution applies: benchmarks for this metric vary widely, so read 10–15 percent as a goal many organizations set for themselves rather than a figure every Claude ticket routing project will land on.